**Using your own fetch implementation for Claude API calls**

A developer with a preferred HTTP implementation can have the Anthropic TypeScript SDK (`@anthropic-ai/sdk`) use it. Out of the box, the library requires that a global `fetch` function is defined. One route is to hand your function to the client at construction time:

```typescript
import fetch from "my-fetch";

const client = new Anthropic({ fetch });
```

The other route is a polyfill, meaning that the imported function is installed as the global by writing `globalThis.fetch = fetch;`. The two names involved are therefore the client option `fetch` and the global `globalThis.fetch`.